**Q: If I make my Claude project public, everyone at the company can read my conversations in it, right? That's why I've been avoiding it.**

No, that's a misconception. Your chats inside a public project remain private, and other members of your organization can't open them unless you manually share them.

What public visibility actually does is make the project discoverable and usable. Any member of your organization can browse or search the Organization tab in the Projects section, find the project, and use it to start a chat of their own. This applies to classic projects on Team and Enterprise plans where public projects are enabled. The new version of projects (beta) can't be shared.